**List Plugins endpoint (`GET /v1/organizations/plugins`)**

List Plugins is an endpoint of the Plugins API in the Claude API. It returns the Plugins created under an organization, ordered newest first. The result covers two groups: Plugins in the organization's own plugin marketplaces, and Plugins that sit in members' personal plugin marketplaces. The endpoint works for Claude Enterprise organizations only. Claude Platform (Claude Console) organizations and organizations with HIPAA readiness enabled cannot use it.